Lucia leads five content writers at a travel company. She has just coached Claude through a webinar write-up, and she doesn't want each writer to work out the house style again on their own.

A custom skill in Claude Cowork preserves that work. Lucia tells Claude her own rules for the task, such as the brand's word counts and voice references, and then asks:

```
Make what we've done in this task so far into a skill called /repurpose-webinar.
```

She reviews the skill and saves it if Claude hasn't already. From then on `/repurpose-webinar` runs with her standards, carrying the brand's word counts, structure, and voice references. Sharing it with her teammates means every content writer starts from the same baseline.